`forceLoginMethod` and `forceLoginOrgUUID` are managed settings through which Claude Code requires a sign-in. When such a requirement is in place and an API key, a token or `apiKeyHelper` is configured, Claude Code refuses to start. Version 2.1.284 (September 28, 2026) improved that refusal so that it names the credential in use, says where it is set, and explains how to remove it.